# Design note: what the Claude Code champion playbook measures

The Claude Code champion kit includes a thirty-day playbook for the champion, the engineer who helps a team adopt Claude Code. It is a loose plan that reflects what tends to work across most teams, and champions may adjust it freely. Each week pairs activities with a signal that they are working.

| Week | What the champion does | Signal |
| --- | --- | --- |
| 1 | Creates the team's Claude Code channel, pins the Quickstart, posts two or three personal examples with their prompts | A few reactions or replies, and at least one question in the channel |
| 2 | Launches the weekly show-and-tell thread, answers each question in public, shares a custom skill or a `CLAUDE.md` snippet | Another person posts their own example |
| 3 | Offers two or three short pairing sessions, collects frequent questions and answers in a pinned FAQ message | The same colleagues return instead of stopping after one try |
| 4 | Identifies a second champion, gives the lead or administrator a brief summary of what is and is not working | Others answer the channel's questions |

All four signals describe what colleagues do, not what the champion produces. They progress from reacting and asking, to contributing, to coming back, to answering.

That progression matches the purpose of the phase called growing the circle. The champion is not constructing a program or taking ownership of a rollout. The task is to establish a small number of lightweight habits that carry momentum after the champion stops pushing. The Week 4 signal is the same condition that marks the role's job as done: questions in the channel are handled by people other than the champion.